**Q: I tried to find `client.files().create()` in the Anthropic Rust SDK and couldn't. How do I add a file, and how do I list or remove files afterwards?**

The method you want is named `upload`, not `create`. `client.files().upload(FileUploadParams)` sends `POST /v1/files`, and awaiting it returns a `FileMetadata` value. Listing is `client.files().list(FileListParams)`, which sends `GET /v1/files` and returns a `Page<FileMetadata>`. Removal is `client.files().delete(FileDeleteParams)`, which sends `DELETE /v1/files/{file_id}` and returns a `DeletedFile`. Upload and list therefore both work with the `FileMetadata` type, while delete has a response type of its own.